**The Federal Register-only fallback**

With no direct RSS or paid feeds configured, a regulatory check can still run on one free feed, the Federal Register API. The output then carries an added note telling the user that only this API was used and why. To widen coverage, the note suggests `/regulatory-legal:cold-start-interview --redo` or a direct edit of `~/.claude/plugins/config/claude-for-legal/regulatory-legal/CLAUDE.md`. This is how Claude is told to handle an empty feed configuration by the `reg-feed-watcher` skill, found in the regulatory-legal plugin of Anthropic's claude-for-legal repository.